**Q: We finally have some ad budget. Which paid options does the campaign-plan skill in Anthropic's marketing plugin consider, and what is each one for?**

Its Channel Selection Guide lists five paid channels. Search ads, also labeled SEM (search engine marketing), are best for high-intent lead capture and take medium effort. Social ads suit awareness, retargeting and lead generation, also at medium effort. Display/programmatic suits awareness and retargeting and is rated low-medium. Sponsored content is for thought leadership and lead generation, at medium effort. Events and sponsorships are best for relationship building and brand, and they are the only paid channel that the guide rates high effort.